Programmatic access, also called the programmatic flow, is one of two credential modes for MCP tunnels on Claude Platform (research preview). The setup component, a `setup` binary, authenticates to the Tunnels API through Workload Identity Federation. It then fetches the tunnel token, generates a CA and a server certificate locally, and registers the CA with Anthropic. No long-lived secret is copied by hand. The mode requires a federation rule with the `workspace:manage_tunnels` scope.